**Q: Is there a machine-readable list of everything a Claude Desktop bootstrap server can set? I see two versions and don't know which to pick.**

Yes. A bootstrap server is your endpoint that returns per-user configuration, and the keys it can set are published as JSON Schemas. They are generated from the same definitions as the configuration reference and updated with each release:

- `/third-party/claude-desktop/schemas/bootstrap-config-v2.schema.json` is the recommended one. It describes a nested response format with a discriminated `inference` object.
- `/third-party/claude-desktop/schemas/bootstrap-config-v1.schema.json` describes a flat format, with managed-configuration key names such as `inferenceProvider` at the top level.

Claude Desktop accepts either format, so an existing flat response keeps working. For a new server, v2 is the recommended choice.